A new Managed Agents vault is made with a POST to `/v1/vaults`, and a GET on the same path lists vaults as `Page<BetaManagedAgentsVault>`. The Anthropic Rust SDK names these calls `create` and `list`. One vault sits at `/v1/vaults/{vault_id}`: GET is `retrieve`, POST is `update`, DELETE is `delete`, and a POST with `/archive` appended is `archive`. Deleting yields `BetaManagedAgentsDeletedVault`, whereas creating, retrieving, updating and archiving each yield a `BetaManagedAgentsVault`. All six methods belong to the beta accessor `client.beta().vaults()`.

```rust
// params: VaultArchiveParams
client.beta().vaults().archive(params).await // BetaManagedAgentsVault
```